**Preconditions for updating a session's agent**

An agent update on a Claude Managed Agents session (beta), meaning a change to `agent.tools` or `agent.mcp_servers`, has two preconditions, and both must be met at once. First, the session's status has to be `idle`, the state in which the agent waits for input. Second, the session can have no open workflow run. A paused run counts as open just as a running one does. If any run is open, the request gets a 400 error, regardless of the `idle` status.